**Email matching between Entra ID SSO and Claude seats**

Email is the primary identifier that Claude uses to connect a single sign-on (SSO) login to a provisioned seat. The comparison is an exact string match. In Microsoft Entra ID, SCIM provisioning and SSO authentication are configured in separate places, and each can read the email from a different user attribute. When SCIM pulls one attribute and SSO sends another, access is blocked, even if the two values differ only subtly. This affects Claude Enterprise plans and Console organizations that use SCIM provisioning.